**`AllowAnthropicCMEKCrypto`: values to fill in**

`AllowAnthropicCMEKCrypto` gets swapped for a version with a compartment condition when an AWS KMS key for Anthropic customer-managed encryption (CMEK) is limited to specific Claude workspaces. The new version's condition needs the Anthropic organization ID and the compartment ID (workspace identifier) of each workspace using the key:

```json
"Condition": {
  "StringEquals": {
    "kms:EncryptionContext:anthropic:org_uuid": ["<ORGANIZATION_UUID>"]
  },
  "StringEqualsIfExists": {
    "kms:EncryptionContext:anthropic:compartment_uuid": ["<COMPARTMENT_UUID>"]
  }
}
```

This swap is not sufficient for a key that already protects data, which requires one additional statement.